**Is it true that a channel always has to have Claude turned off before the Claude Tag API lets you remove it?**

There is one exception. An organization under a restricted compliance configuration, such as zero data retention, can remove a channel while Claude is on in it. Under that configuration, the Claude Tag API refuses every `POST` request with the `403` error `compliance_configuration_restricted`, but it still accepts `DELETE` requests.

Other organizations must turn Claude off first. If they try to remove a channel where Claude is on, they get the `400` error `slack_channel_enabled`. The Claude Tag API is a beta feature available only to Claude Enterprise organizations.